A wholesale florist keeps his books in QuickBooks and wants a Monday view of what sold, who is late paying and how heavy wages are. He needs exact definitions to show his bookkeeper.

The report-builder skill in Anthropic's Small Business plugin includes a sample report spec, a saved report definition, called "Monday operating pack". Its metrics all come from QuickBooks:

```
Metrics:
  Sales          =  sum of invoice totals, excluding tax   [QuickBooks]
  AR aging       =  open invoices bucketed 0-30 / 31-60 / 61+ days past due   [QuickBooks]
  Labor percent  =  payroll expense / net revenue          [QuickBooks]
```

In this sample, sales is the sum of invoice totals with tax left out. AR aging sorts open invoices into three buckets by lateness: 0-30, 31-60 and 61+ days past due. Labor percent is payroll expense divided by net revenue. The sample runs weekly on Monday over the trailing 7 days.